An IT administrator is handed a draft trial protocol and asked whether his team can support what it says about storing data. He looks for the part describing servers, logins, change logs and paper files.

In protocols drafted with the clinical-trial-protocol skill from Anthropic's anthropics/healthcare repository, this is the data security part of Section 10.9. For electronic systems, data are stored on secure, password-protected servers and encrypted during storage and transmission. Access is role-based, with unique user IDs. Audit trails are 21 CFR Part 11 compliant: the system logs all data entries, modifications and deletions with user ID and timestamp. Regular automated backups and a disaster recovery plan complete the list.

For physical records, source documents and regulatory documents are stored in locked cabinets, and only authorized site personnel have access.